# Flash cards: thread error codes and the SDK thread helper

The cards cover message threads, a beta Messages API feature (header `message-threads-2026-08-12`) in which a create request stores a conversation and continue requests add only new messages.

**Front:** Which errors on a continue request does the helper absorb?
**Back:** `thread_not_found`, `thread_already_continued` and `thread_continue_in_flight`. It replays, which means that it sends the full conversation once in a new create request.

**Front:** Which two thread errors must application code expect by default?
**Back:** `thread_fingerprint_mismatch` and `thread_unsupported_request`.

**Front:** How do you keep a conversation going after `thread_unsupported_request`?
**Back:** Create the helper with `unsupported_request_behavior` set to `continue_unthreaded`. It then carries on without `thread`.

**Front:** A replay succeeds, yet the very next continue request returns `thread_not_found`. What does that suggest?
**Back:** The API might be unable to store this conversation.

**Front:** What does the helper do then?
**Back:** With `continue_unthreaded`, it stops using `thread`. Without it, the full conversation is replayed on every turn.

**Front:** How is the option spelled in TypeScript, Java and PHP? In Go and C#?
**Back:** `unsupportedRequestBehavior` in the first three, `UnsupportedRequestBehavior` in the other two.

**Front:** How is the value written in Ruby, Java and C#?
**Back:** `:continue_unthreaded`, `CONTINUE_UNTHREADED` and `ContinueUnthreaded`, in that order.

**Front:** And in Go?
**Back:** `BetaMessageThreadUnsupportedRequestBehaviorContinueUnthreaded`.